Placing a transaction-mode connection pooler between a self-hosted Claude Managed Agents server and PostgreSQL leaves two connections that need another route. One listens for notifications, and the other belongs to the server's `migrate` command. By default both follow `store.database_url`, so they would reach the pooler too. Route them around it by setting `store.listen_database_url` (variable `CMA_STORE__LISTEN_DATABASE_URL`) for the listener and `store.migrate_database_url` (variable `CMA_STORE__MIGRATE_DATABASE_URL`) for migrations. These settings apply only with `store.backend: postgres`.